A session in Claude Managed Agents (beta `managed-agents-2026-04-01`) depends on an agent that already exists. Agent creation is therefore the required first step, done with `POST /v1/agents`, which returns an ID such as `agent_abc123`. Only after that does `POST /v1/sessions` make sense, because the `agent` field of the session body references the agent that the earlier call created.